`evals/` is the folder in which Anthropic's launch-your-agent skill for Claude Code collects the eval cases, or test cases, that a founder supplies during the interview (question Q2b). The cases are not all used at once. Case 1 becomes the input for the run of v0, the first version of the founder's agent on Claude Managed Agents, and the remaining cases are held back.